**How to run the Chief of Staff breakout of the agent-sdk-workshop for the first time**

These steps apply to the Chief of Staff Agent exercise in Anthropic's agent-sdk-workshop repository, where an agent prepares a startup CEO for meetings using mock data.

1. **Launch it from the repo root.**

   ```bash
   ./workshop breakout chief-of-staff
   ```

2. **Pick a task.** Pressing Enter runs the default, which is board meeting prep. Typing something else runs that task instead.

3. **Open `config.py`.** This Python file is your workspace. It has two things for you to change: the component selection, meaning which tools and sub-agents are enabled, and the system prompt.

4. **Note what is already on.** The starting config enables three tools, `schedule`, `knowledge` and `memory`, and two sub-agents, `summarizer` and `writer`. A sub-agent is a helper that the main agent delegates work to, as when it passes drafting to `writer`.

5. **Go beyond the default task.** The workshop suggests these test prompts:
   - "Prep me for the Ironvane Freight Systems call on Thursday."
   - "Draft a follow-up email to Morgan Lee after the Ironvane call assuming it went well."
   - "What's the hardest board question I'll get tomorrow and what's my answer?"
   - "I prefer one-line bullets, not full sentences. Remember that."

The fourth prompt is only half of a test. Once the agent has been told the preference, run it again and check whether the new output arrives as one-line bullets.